**What limits web search and fetch in Claude Managed Agents?**

*I assumed the web tools run in the agent's sandbox like `bash` does. Which settings control where they can go?*

In Claude Managed Agents (beta), `web_search` and `web_fetch` run on Anthropic's servers, outside the sandbox. Two limits apply to them: the tool's own domain list, and your organization's web search and web fetch settings in the Claude Console.

A third limit depends on the environment. In a `limited` cloud environment, meaning one with limited networking, the environment's allowed hosts restrict these two tools as well. When you review what the web tools can reach, check the domain list, the Console settings and, for a `limited` cloud environment, the allowed hosts.